When a host matches both an allow rule and a deny rule in Anthropic Sandbox Runtime (srt), the connection is denied, because the deny list is consulted before `network.allowedDomains` and outranks it. A denial can be narrowed to one destination port with a `:port` suffix, and a deny-all entry can be written as a bare `*` or as `*:22`. The array that holds these rules is `network.deniedDomains`.